Results from a subscription service's Realize campaign fell sharply on a Tuesday, and the growth analyst has to explain why and propose a remedy. The Realize Plugin, listed in the Claude plugin marketplace, includes `optimize-campaign` for such cases. It diagnoses a Realize campaign that is underperforming or that had a discrete performance event, and it prescribes fixes. The component follows a set order. First it walks through 5 mandatory pre-checks, and only then does it route the case. RCA is the route taken when something broke on a specific date. Because the analyst can point to the day the drop happened, her case matches that route, though the 5 pre-checks still come before it. A campaign that is simply underperforming is also within the scope of `optimize-campaign`.